Tomás is a freelance copywriter with two jobs due Friday. A client sent him a rival's video ad and asked how it is put together. The same client wants to know whether the text Tomás drafted for a Meta campaign might run afoul of Meta's rules for ads.

Both tasks are listed capabilities of Hermoso Ad Research, a plugin in the Claude marketplace. It can break down a video ad, and it can check ad copy against Meta's advertising standards. The video breakdown and the policy verdict on his copy are written by an AI model run by Hermoso AI, so Tomás should describe them to his client that way. The plugin is read-only, and it requires a Hermoso account, free to start.